**When the link to your closed Claude account's data no longer works**

Suppose you closed your personal Claude account from your Team or Enterprise organization account with "Start fresh," asked for a copy through "Download your data," and opened the email two days later. The link would be past its 24-hour limit. For an expired link, or one that simply refuses to open, the next step is to contact Support. You might not be able to handle it alone: the request may have to come from an Owner of your organization on your behalf.